A market news widget shows a JSON summary filling in live and draws on web results. Its developer, using Claude Haiku 5.5, is reading Anthropic's guidance to decide how the partial output and references should be handled.

The relevant feature is structured outputs, which make a response follow a JSON schema, but two pieces of guidance don't cover this model. "Streaming structured outputs" describes only models later than Claude 5.5. The same is true of the note on citations with web search in "Structured outputs". Claude Haiku 5.5 belongs to the earlier group, along with Claude Mythos Preview and every model numbered 5.5 or lower.

On those earlier models, structured outputs stream in smaller pieces than on later ones. The developer should consult "Structured outputs on Claude 5.5 and earlier" and not build the widget on either of those two descriptions.